**The zero data retention guarantee in EFS**

Zero data retention is one of the guarantees of Anthropic's Enterprise Frontier Safeguards (EFS). The customer brings their own storage and stores their own data. Inputs and outputs are deleted promptly after they're written to that storage, so neither Anthropic nor the cloud provider keeps a copy. The customer also configures their own access policies and audit logging and encrypts safety data with their own keys. The guarantee applies once EFS is live with the customer's own bucket.